**Q: I assumed the Claude Agent SDK for TypeScript gave me no control over an MCP server connection once it was set up. Can I reconnect one or switch it off from code?**

You can. Version 0.2.21 of the Claude Agent SDK for TypeScript added two methods for managing MCP (Model Context Protocol) server connections: `reconnectMcpServer()` and `toggleMcpServer()`.

The same release extended `McpServerStatus`, the type that describes a server's state. It gained `config`, `scope` and `tools` fields for richer server introspection, and it gained a `disabled` status. Code that branches on a server's status and was written before 0.2.21 should add a case for `disabled`.